**Doesn't `end_turn` mean my loop is finished?**

*I exit whenever Claude ends its turn, but my background test run is sometimes still going at that point.*

With async tools on the Claude Messages API, check for running calls before you exit. Anthropic's async tool loop tutorial handles a turn that ends during a running call in three steps. It stores the response, waits up to 30 minutes (`MAX_IDLE_SECONDS = 1800`) for a running call to finish, and then sends the late results, which are the final results of the background work.

The loop ends on such a turn in two situations: nothing finishes within those 30 minutes, or no call was running when Claude ended its turn.